A workspace spend limit caps a workspace's monthly spending on Claude Platform. It is set in the Claude Console at `platform.claude.com/spending/spend-limits`. Under **Workspace limits**, pick the workspace from the dropdown menu, then click **Set limit** or **Adjust limit** next to **Monthly spend limit**. If Anthropic bills the organization directly, email alerts for a spending amount you choose are also available through **Add notification** or **Edit** next to **Email notifications**.